MM/DD/YYYY is the format in which the current date and the date of birth appear in a templated prior authorization letter, through `[DATE]` and `[DOB]` respectively. Codes arrive separated by commas: diagnosis codes through `[ICD10_CODES]`, and CPT/HCPCS procedure codes through `[CPT_CODES]`. To cite the coverage policy, a template uses `[POLICY_TITLE]` for the title and `[POLICY_ID]` for the identifier. These conventions belong to the Prior Authorization Review skill, a Claude Code skill in anthropics/healthcare.